**Getting a message read while a subagent or skill command is running in Claude Code**

A subagent busy with a command can still read your message immediately: from that subagent's view, send it with ctrl+enter, and the running command goes to the background. Claude Code calls this key send now, and the behavior came with release 2.1.286 (September 30, 2026). That version also stopped the key from ending a shell command that belongs to a skill, backgrounding it instead.